**Do I need a separate parser for each Claude Managed Agents webhook event type? What does the JSON body look like?**

One parser is enough, since every payload from Claude Managed Agents webhooks (beta) has the same structure:

```json
{
  "type": "event",
  "id": "whe_9d5c1f7e...",
  "created_at": "2026-03-18T14:05:22Z",
  "data": {
    "type": "session.status_idled",
    "id": "sesn_01XYZ...",
    "organization_id": "8a3d2f1e-...",
    "workspace_id": "c7b0e4d9-..."
  }
}
```

Note that `type` and `id` each appear twice. At the top level, `type` is `"event"`, `id` identifies the event, and `created_at` says when it occurred. Inside `data`, `type` names what happened and `id` identifies the resource it happened to, here a session. The `data` object also carries `organization_id` and `workspace_id`. The full resource isn't in the body, so fetch it using `data.id`.